**My understanding is that the Colorado AI Act's start date got pushed back to mid-2026. Correct?**

Yes, according to the AI Governance Currency Watch in Anthropic's claude-for-legal repository (the ai-governance-legal plugin's list of fast-moving AI law, last verified 2026-05-10). As of May 2026, it records that the effective date of SB 24-205, the Colorado AI Act, had been postponed to June 30, 2026 by SB 25B-004. It also notes a further possible move: a pending ADMT Framework rewrite would push the date to January 2027. That rewrite was still pending at the time, so the file says to verify the status with the Colorado Attorney General at coag.gov before relying on either date.